**No project folders from members' computers**

Dana administers Claude for Government for a records office. Her staff use Claude Desktop for drafting and research, and she does not want them pointing Claude at any folder on their computers as a project folder. She worries that shutting folders off would also leave Chat and Cowork with nowhere to work.

The setting she needs is **Allowed workspace folders**, under Sessions and access on the **Config** page of the admin portal. It decides which folders members can pick as a project folder in Claude Desktop, and its default is **Any folder**. Checking **Block all workspace folders** allows none. Claude can still work in Chat and Cowork after that, using folders it creates inside its own sandbox. Dana can set this at the tenant or the organization level.